The Print.com connector for Claude can produce a shareable link for a product that a user has configured. This link is a selector URL, and it is the same link that the Print.com website uses. The user can pass it on to a colleague or a customer. Print.com BV calls the feature "Shareable product links", and the connector's tools include `get_product_share_url`.